**Incoming thinking blocks: which models Claude Sonnet 5.6 accepts them from**

Thinking blocks hold a model's reasoning, and Claude Sonnet 5.6 can read them from more models than its predecessor. It reads blocks from Claude Opus 5.5 and Claude Opus 5, both of which are unreadable to Claude Sonnet 5.5. For a conversation that moves to Claude Sonnet 5.6 on the Claude API, the outcome depends on the starting model:

| Moving from | Reasoning kept? |
|---|---|
| Claude Opus 5.5 | Yes |
| Claude Opus 5 | Yes |
| Claude Sonnet 5.5 | Yes |
| Claude Opus 5.6 | No |